Three tools, named `start_here`, `search_programs` and `get_program`, make up the tool list of a Claude connector built to help military and veteran families find and access resources. The connector that provides this set was built in partnership with Blue Star Families and is listed in the Claude marketplace as Military and Veteran Family Assistant.